**Q: Once Claude has pulled the supported exchanges from Tres, how is it supposed to show them to me so I can choose one?**

As an alphabetical dropdown. The `tres-wallets-upload` skill, part of the TRES Finance plugin for Claude Code, tells Claude to take the validated exchanges (the live list returned by the TRES MCP `allValidatedExchanges` query) and sort them A-Z by `displayName`. It then has Claude present them as a native `<select>` dropdown using `ask_user_input_v0`, or inline in a `show_widget` form. The layout is meant to mirror the Tres UI, with a "Connection Guidelines ↗" link placed alongside the label. This happens in step EX-1, the first step of the skill's exchange flow.